**Questions about keeping a competitive teardown current in Claude Cowork**

*How do I separate competitors' recent releases from long-term positioning?*
Ask for them explicitly. The phrase "everything they shipped last quarter that we haven't answered" turns the competitors' changelogs into a backlog conversation, distinct from evergreen positioning.

*Which skill helps if that conversation changes our priorities?*
The Product Management plugin includes `/roadmap-update`, which can update a product roadmap, create one or reprioritize it.

*Competitors keep shipping after we look. Can Claude refresh the teardown?*
Yes, with a scheduled task. Ask Claude to set one up, or open Scheduled in the sidebar. This example uses `/competitive-brief`, the plugin's competitive analysis skill:

```
Set up a scheduled task for every Monday at 9am: if a new quarter folder exists under Product/competitive, run /competitive-brief, write the matrix and gap brief there, and post a one-line summary of new exposed cells.
```

The task checks every Monday at 9:00am. When a new quarter folder is present, the skill runs against the standing competitor set and writes the refreshed matrix and the list of unanswered releases to that folder.

*How do marketing and sales see the same picture as product?*
Share your customized `/competitive-brief` with them. A customized version holds the competitor set you track, the taxonomy of your matrix and the language you use for scoring. PMs, marketers and sellers then read the market against one grid, and the "where are we exposed" conversation begins from one source of truth.